**Q: Can I give Claude Sonnet 5.6 new system instructions or a different set of tools once a conversation is already underway?**

Both are possible. Claude Sonnet 5.6 lets you add system messages partway through a conversation, and it lets you change tools mid-conversation, though the tool-change capability is in beta. You gain these abilities when migrating from Claude Sonnet 5, Claude Sonnet 4.6, Claude Sonnet 4.5, Claude Sonnet 4 or Claude Haiku 4.5. Be careful how you take a tool away: merely leaving it out of the request counts as an edit to earlier turns on Claude Sonnet 5.6, so use a `tool_removal` block, also in beta.